**Claude Code 2.1.233 and the 2.1.232 Bash permission changes**

Claude Code 2.1.233 reverted two Bash permission changes from 2.1.232: the one for Cygwin-style symlinks on Windows and the one for input redirections (`< file`). The changelog said a narrower version would return in a later release. Version 2.1.233 also fixed a 2.1.232 regression on Windows, where auto mode repeatedly stopped for manual approval on ordinary Bash commands of this form:

```bash
cd <dir> && <command> > file
```